**Fewer round trips for a long history**

Tomás builds an internal dashboard for a logistics team, showing how a dispatch agent's remembered notes changed over time. The history arrives 20 rows per request, and filling the table takes many calls.

Twenty is the default page size of the beta List Memory Versions endpoint, which lists the recorded changes in a Managed Agents memory store on Amazon Bedrock. The `limit` query parameter sets the maximum number of versions per page and accepts values from 1 to 100, so Tomás can ask for up to 100 at once:

```
GET /anthropic/v1/memory_stores/{memory_store_id}/memory_versions?limit=100
```

One exception applies. With `view=full`, which includes each version's text `content`, a page holds at most 20 versions. His table shows only dates and paths, so the default `basic` view is enough and the larger pages are available.